An office manager arranges flights for a small architecture firm. Before suggesting a Claude travel plugin to the partners, he wants the exact names of the tools it offers for air travel and seating.

SlickTrip's listing in the Claude marketplace names its tools. Those for flights and seats include:

- `search_flights`
- `search_return_flights`
- `track_flight`
- `price_calendar`
- `add_flight_bucket_list`
- `flight_lookup`
- `route_airlines`
- `seat_availability`
- `track_seats`
- `booking_options`

The listing gives these as names only and describes the features separately. SlickTrip searches flights with live prices, shows a route's cheapest days on a calendar, looks up open seats on a specific flight, and sets alerts on a fare, a seat or a flexible-date bucket list. It lists current sellers at buying time but does not sell tickets itself.